# Review checklist: access_policies rules that can miss

A statement in the Claude Office add-in's `access_policies` setting can be well formed and still fail to match the documents it was written for. The claude-for-msft-365-install plugin (anthropics/financial-services) identifies these cases for label-name rules (`mip_label_name`) and path rules (`file_path`).

- **A name rule stands alone.** Once a tenant enables co-authoring for files with sensitivity labels, Office can keep a label solely in `docMetadata/LabelInfo.xml`, where the GUID appears but the name does not. A name-only `deny` then passes the file, while a name-only `allow` shuts it out. Put the label's `mip_label_guid` in the same resource, or every sublabel's GUID for a parent group. The build script warns when the GUID rule is missing.
- **The share has another spelling.** Paths are compared as Office reports them, with ASCII case folding, `\` treated as `/` in Windows paths, and `file:` URLs read as paths. A mapped drive letter, DFS namespace or different server name needs its own identifier.
- **Encoding differs.** SharePoint and OneDrive report percent-encoded URLs, so a space is `%20`. Non-ASCII characters have to be identical.
- **The document has no path.** An unsaved document, or one with an unreportable path, escapes a path `deny` and is refused by an `allow` list.
- **The file was just saved elsewhere.** The new path counts once the pane regains focus.
- **The rule targets uploads.** `file_path` never matches `uploaded_file`; only the open document is gated.
- **Path and label identifiers share a statement.** Add-in versions that predate `file_path` drop the entire statement, so keep path identifiers separate to preserve the label rules.

One mistake runs the other way and matches too much: a prefix lacking a final separator, such as `//fileserver/restricted`, also covers `//fileserver/restricted-archive/`.